**`replacesBuiltinTools` for Web Fetch**

`replacesBuiltinTools` is a key for a remote or local server entry in `managedMcpServers` in Claude Desktop on third-party (3P). It makes your own MCP server fetch every page that Web Fetch reads for Claude. Give the fetch tool's name as the server lists it:

```json
"replacesBuiltinTools": { "WebFetch": "fetch_page" }
```

Your tool gets the page's `https` address in an argument named `url` and returns the page as text. Older versions of Claude Desktop either ignore the key or turn Web Fetch off.